Elias, a site reliability engineer, has two views to show in one Claude Code panel and wants to flip between them with the number keys.

A Claude Code mod can build tabs in a pane out of `Button` elements placed in a row. A module-level variable remembers the active tab, and the `ui.render` hook draws that tab's content under the row. Each button uses `plain: true`, a hotkey such as `1` or `2`, and `dimColor` when its tab isn't open:

```javascript
// module level
let tab = 'one'

// inside the ui.render hook
const tabButton = (name, label, hotkey) =>
  Button({
    key: 'tab-' + name,
    label,
    hotkey,
    plain: true,
    dimColor: tab !== name,
    onPress: () => {
      tab = name
      $.ui.invalidate('ui.render')
    },
  })
```

Elias puts `tabButton('one', 'One', '1')` and `tabButton('two', 'Two', '2')` in a row `Box`. The pane shows `1: One` and `2: Two` across the top, and he chooses the body beneath by checking `tab`.